An offboarding routine at an architecture-software firm wraps every call in a handler that swallows errors, then marks the ticket "done". The security reviewer flags it: nobody can tell whether a departing engineer really lost access to the Claude Console organization.

The reviewer is right. With the Claude Platform Admin API, a request that removes access and fails leaves that access in place, so each such request must be checked for success. In Python, the routine should close the ticket only after the call returns the removed member:

```python
import anthropic

client = anthropic.Anthropic()

removed_user = client.organization.users.remove("user_01WxYzAbCdEfGhJkMnPqRsTu")

print(f"id: {removed_user.id}")
```

This call sends an access token: set `ANTHROPIC_AUTH_TOKEN` and unset `ANTHROPIC_API_KEY`, since the SDK sends the API key when both are set. The same check belongs on workspace-member removals and key deactivations.